**Ironclad Contracts**

Ironclad Contracts is a plugin listed in the Claude marketplace at claude.com/marketplace/plugins/ironclad. Its tagline reads "Plain language search for faster contract answers and manage your contractual obligations." The tagline names two jobs. The first is search: a user asks about contracts in ordinary words and gets answers back. The second is obligation management, meaning work on the contractual obligations tied to Ironclad records. The listing carries an "Add to Claude" link.